**There's an `ANTHROPIC_GOOGLE_CLOUD_LOCATION` variable. Which value gives me the US multi-region on Claude Models on Google Cloud (Anthropic managed)?**

None does. That variable defaults to `global` and should stay there. Regional and multi-region endpoints belong to Vertex AI, the Google-operated offering, and the Anthropic managed platform has no match for them.

US-only inference is a request parameter on this platform. Include this field in the body of every request that should run in the US:

```json
{ "inference_geo": "us" }
```

The setting applies per request, so each call site has to send it. It carries a 1.1x price multiplier, the same one as on the Claude API.